**Q: What does the Ankra plugin for Claude offer for a security check, and what does it offer when something is broken?**

A: Each job has its own slash command. For security, `/ankra-harden` runs a security pass over an Ankra organisation, covering tokens, access grants, secrets and image findings. For failures, `/ankra-triage` investigates a failing workload, deployment or Ankra operation and proposes the fix. Their scopes differ: hardening looks across an organisation, while triage starts from something that is failing. The triage command is described as proposing the fix after its investigation.